**I'm new to the Qodo plugin, and my guess is that some of the rules it returns in Claude Code are mandatory while others are more like suggestions. Is that how it works?**

Yes. The rules that the Qodo plugin's qodo-get-rules skill fetches from Qodo's rules database come with severity levels, and there are three of them: error, warning, and recommendation. Those levels are there so that you know which rules are strict requirements and which are advisory. Alongside severity, the skill ranks the standards it returns by their relevance to the current task, so a result tells you both how well a rule fits the work and how strict it is.